Consider an agent that files tickets every night: a second run could file them again, and a skipped run would leave the work undone. If its Claude Managed Agents cron schedule (beta) sits in the early morning of a timezone with daylight saving, either outcome can happen. A time missing on the spring-forward day produces no firing, and a time repeated on the fall-back day produces two. The fix for this scheduled deployment is to use UTC or to pick an hour outside 1-3 AM local time.